Kwame's Claude Agent SDK agent connects to its MCP (Model Context Protocol) server without trouble, but one tool generates a long report and gets cut off partway through. He raised `MCP_TIMEOUT` and saw no change.

He adjusted the wrong limit. `MCP_TIMEOUT` controls the connection timeout, meaning how long a server gets to start and connect. The time a running tool call may take is set by a separate environment variable, `MCP_TOOL_TIMEOUT`, which is the one Kwame needs.

TypeScript offers a narrower option for SDK MCP servers, the kind that run in-process and are created with `createSdkMcpServer()`. Passing `timeout` to `createSdkMcpServer()` sets the tool-call limit for that single server. If Kwame's report tool lives on such a server in a TypeScript application, he can set the limit there for that one server.